If only the settings or key files changed, or if you run on Kubernetes, finish an agent identity configuration on self-hosted Claude Managed Agents with the procedure for applying a change to the settings file. Setting up the token issuer on a Docker Compose stack ends differently. There, a restart isn't the right action; go to the directory of the Compose file and run `docker compose up -d`.